**What does streaming buy a person who's watching the screen?**

*Building a tutoring app on the Claude API. Students ask, wait, then get a wall of text. What would streaming change, and what wouldn't it?*

Right now each student waits for the last piece of output before reading a word. With streaming, which delivers the response as it is produced, they begin at the first visible output. That is why it suits user-facing requests such as yours.

It leaves the thinking phase untouched. If the model thinks before it answers, a streamed response can still begin with several seconds in which nothing appears. Covering that gap is a separate job, done with the `display` field on the thinking configuration or with something your app shows itself. Measure the time until a student first sees anything.